The Admin and Billing roles determine when to start moving a Linked billing customer to a different Claude organization (Claude Platform OAuth, beta). Begin only when a person holding one of those roles in the new organization is ready to approve. Timing matters because the move interrupts billing: from the moment of the unlink until you exchange the code of an approval for the new organization, requests that bill the customer are refused.